`com.anthropic.core.MultipartField` is the class through which methods of the Anthropic Java SDK accept files. For a local file, its builder takes an input stream as `value` plus a `contentType`. The built field goes into `FileUploadParams`, and `client.files().upload(params)` returns a `FileMetadata`. Those two types live in `com.anthropic.models.files`.

```java
FileUploadParams params = FileUploadParams.builder()
    .file(
        MultipartField.<InputStream>builder()
            .value(Files.newInputStream(Paths.get("/path/to/file.pdf")))
            .contentType("application/pdf")
            .build()
    )
    .build();

FileMetadata fileMetadata = client.files().upload(params);
```